A data engineer runs long sessions with Claude Code and has two small wishes. Some commands against a flaky staging server fail and need another attempt, and he would like a clickable control in the terminal for a task he repeats often.

Claude Code mods cover both. A mod is a small TypeScript function that runs before, after, or instead of an action Claude Code takes. According to Anthropic, a mod can rewrite a prompt, block or retry a tool call, redact secrets from tool output, or add buttons and panes to the terminal or the desktop app. Retrying a tool call addresses his failing commands, and adding a button addresses the repeated task, in either the terminal or the desktop app. He can ask Claude Code to write the mod. Since mods run without a sandbox, any he installs should come from a source he trusts.